**I started a Fred session in the Fred app earlier today. I believe Claude can carry on with it through the Fireflies connector instead of beginning again. True?**

True. Through the Fireflies connector, Claude can pick up a session that you started in the Fred app. Fred is the Fireflies AI assistant, and it works in the background. The Fireflies listing in the Claude marketplace gives that background operation as the reason for three abilities: Claude can run several Fred sessions at once, it can ask follow-up questions within the same session, and it can continue a session you began in the Fred app. The Fred permissions must stay checked when you connect for Fred to be usable.